A developer at a language school has a note-taking bot that drops out of long Zoom classes when the network wobbles. She wants it to tell a brief hiccup apart from a real disconnection.

The example Linux Meeting SDK bot in the Zoom plugin watches the connection mid-meeting in its `onMeetingStatusChanged` callback, treating each status differently:

```cpp
case MEETING_STATUS_RECONNECTING:
    cout << "[BOT] Connection lost, SDK is reconnecting..." << endl;
    break;
case MEETING_STATUS_FAILED:
case MEETING_STATUS_DISCONNECTING:
    handleDisconnection(iResult);
    break;
case MEETING_STATUS_INMEETING:
    if (reconnectionAttempt > 0) {
        cout << "[BOT] Reconnected successfully!" << endl;
        reconnectionAttempt = 0;  // Reset counter
    }
    break;
```

On `MEETING_STATUS_RECONNECTING` the bot only logs, since the SDK is already reconnecting. `MEETING_STATUS_FAILED` and `MEETING_STATUS_DISCONNECTING` both hand off to `handleDisconnection`, the bot's own retry logic. Reaching `MEETING_STATUS_INMEETING` after one or more attempts resets the counter to 0.